A colleague handed Mei-Lin a Python script that offers lab-inventory tools over the Model Context Protocol (MCP). She wants her C# app to launch that script and talk to it, and she has begun hand-coding process startup and pipe reading.

The `ModelContextProtocol` package for C# replaces that work. A `StdioClientTransport` describes the command that runs the server and uses stdio (standard input and output) for communication. `McpClient.CreateAsync()` then initializes the client with that transport:

```csharp
using ModelContextProtocol.Client;

var command = "python";
string[] arguments = ["path/to/server.py"];

var clientTransport = new StdioClientTransport(new()
{
    Name = "Demo Server",
    Command = command,
    Arguments = arguments,
});

await using var mcpClient = await McpClient.CreateAsync(clientTransport);
```

The server is started with the command and arguments she supplies. In the C# client tutorial, which requires .NET 10.0 or higher, those two values are derived from the server path given on the command line.